A team building a product-tagging service for an online furniture shop wants Claude to go straight to a label with no reasoning step. A second team at the company finds that its model never reasons first and wants it to start.

Both teams use the `thinking` parameter of the Claude Messages API. Thinking is the step in which Claude works through a problem before it answers. In the Messages API it is on by default, and the tagging team can switch it off with this value:

```json
"thinking": {"type": "disabled"}
```

That works only on models that accept the `disabled` value. The second team has the opposite case: where thinking is off by default, setting the `thinking` parameter turns it on. The value used to request a response with thinking is `{"type": "adaptive"}`.